**Q: I opened the MCP Inspector in my browser for the first time and three servers I never added were already listed. What are they?**

They are samples. On a first launch, the MCP Inspector web client seeds its catalog, the file that holds the server list, with these entries:

1. A filesystem server scoped to `/tmp`.
2. The canonical "everything" reference server.
3. The MCP org's hosted example server, which uses Streamable HTTP with OAuth via dynamic client registration.

The samples come from the web client only. The Inspector's CLI and TUI seed an empty catalog instead. A file passed with `--config <path>` is never seeded, because it is read-only.